Gwen, the contracting agent of the health insurer Curative, responds when a medical practice fills in the form on Curative's website. It researches the practice and replies with proposed rates, which it bases on two inputs: a purchased claims data set and the price-transparency files that payers are now required to publish. Gwen also shows providers this market rate data to help with negotiations. Outbound deals demand more persistence because practices are busy, and some providers answer only after the fourteenth email and the ninth fax.